An MCP server that connects to Claude Code with 0 tools gets flagged, and each connected server has its tool count displayed; both come from the `/mcp` command as updated in release 2.1.128. That release also explains why a previously configured server might be skipped with a warning: its name may now be reserved. The reserved server name is `workspace`.